A Go service that classifies server alerts with Claude must pass through a vendor's gateway that reads `X-Api-Key`. The developer upgrades the Anthropic Go SDK and sets that header by hand. On machines where `ANTHROPIC_API_KEY` is defined, a second credential shows up in the request.

The Go SDK for Claude API version `2026-10-21` sends a key from `option.WithAPIKey` or `ANTHROPIC_API_KEY` as `Authorization: Bearer <key>`. To stay on the old header, pair two options when creating the client:

```go
client := anthropic.NewClient(
	option.WithHeader("X-Api-Key", apiKey),
	option.WithHeaderDel("Authorization"),
)
```

`option.WithHeader` puts the key where the gateway looks for it. `option.WithHeaderDel("Authorization")` stops a key found in `ANTHROPIC_API_KEY` from going out as well. If the vendor later reads `Authorization`, the developer can use `option.WithAPIKey` in place of the pair.